**Why does Claude Code say a server "no longer works" or that my design system moved?**

*My Claude Design setup used to work. Now I see "has closed, so this server no longer works". Is this a network outage that I should wait out?*

This message is about a migration. Claude Code has three messages that relate to the move from standalone Claude Design to Claude:

- `has closed, so this server no longer works`
- `This design system moved to Claude`
- `This design system is moving to Claude`

If you see any of them, look at the migration from standalone Claude Design to Claude. The support article that covers it is "Migrate from standalone Claude Design to Claude", at https://support.claude.com/en/articles/17440474-migrate-from-standalone-claude-design-to-claude.